Mei, a front-end developer, maps `myapp.test` to her local server in `/etc/hosts`, and her sandboxed test runner is refused because the name resolves to loopback. Anthropic Sandbox Runtime (srt) has no separate carve-out list for this case. She allow-lists both the name and the address:

```json
{
  "network": {
    "allowedDomains": ["myapp.test", "127.0.0.1:3000"]
  }
}
```

srt's resolved-address check, which blocks allowed hostnames from resolving to addresses such as loopback, leaves IP-literal allowlist entries alone because listing one is an explicit choice. A hostname may also resolve to an otherwise-denied address when that literal, on that port, is in `allowedDomains`, since reaching it by name grants nothing extra. An IP literal in `deniedDomains` still wins. `localhost` and names under `.localhost` resolve to loopback or an allow-listed literal and nothing else.